**Which failure details a script can count on from the MCP Inspector CLI**

When an MCP Inspector CLI run fails, two details are guaranteed in the JSON written to stderr: a stable failure name and a message. They arrive as `code` and `message` inside the error envelope, with `error` serving as the catch-all name and values like `usage`, `unreachable` or `tool_is_error` covering specific cases. The underlying error, the HTTP status and the URL are included only when known, as `cause`, `status` and `url`, so a script should allow for their absence. Any secret in a URL's query string is redacted.